Deciding what counts as "good enough" and "cheap enough" happens before the eval runs, not after the results arrive, when the goal is a lower cost for a Claude-powered app. The developer names a range around the current configuration's score, and a candidate's held-out score must land in it. The developer also registers an amount by which the candidate must undercut the current cost, strictly, using the pricing basis that was stated up front. The first threshold is the quality band and the second is the cost margin, the first two of three adoption gates.